**The subject check on a gateway connected to Claude Tag**

A gateway's subject check is what makes it refuse tokens whose subject isn't your organization. Claude Tag's connection check, in the **Connect a gateway** dialog of Federated agent access, tests it with such a token and expects 401 or 403. A 2xx answer shows that the subject check is missing or wrong. Fix a gateway that might accept tokens for a subject outside your organization before you connect it, and don't use **Skip the check** to get around the failure.